A product counsel at a software company finished the setup interview for her legal AI tooling last month. The person who approves AI launches has since changed teams, and she wants to correct that one entry without answering every setup question again or opening a config file.

The AI Governance plugin (`ai-governance-legal`) in Anthropic's GitHub repository anthropics/claude-for-legal has a skill for this, called `customize`. She runs:

```
/ai-governance-legal:customize
```

The skill provides guided customization of the AI governance practice profile, the stored record of her team's positions, people and preferences. Its purpose is to change one thing without re-running the whole cold-start interview, which is the plugin's first-run setup, and without hand-editing YAML. Approvers sit in the profile's People group, so she picks that group and supplies the new name.